**Troubleshooting: errors from Get RBAC Group Claude Code Managed Settings**

This entry covers `GET /v1/organizations/claude_code/managed_settings/rbac_groups/{rbac_group_id}` in the Claude API. The endpoint is part of the beta Claude Code Managed Settings API, which is limited to Claude Enterprise organizations.

**Symptom: the call returns `404`.**

More than one cause leads to this status, so check each of them.

- *The beta header is missing.* Every request needs `anthropic-beta: ce-claude-code-managed-settings-2026-10-06`, and leaving it out yields `404`.
- *The organization is not enabled for this beta.* Such an organization gets `404` even when the header is present.
- *The body carries `rbac_group_managed_settings_not_found`.* This is the endpoint's own 404 code, found at `error.details.error_code` in the response body.

While looking at the URL, compare the last path segment with the expected form. `rbac_group_id` is the RBAC Group's ID as a string, and it starts with `rbac_group_`, as in `rbac_group_012rppKaSVsmTo6NqRDXQXNF`.

**Symptom: the call returns `400`.**

Read `error.details.error_code`. The endpoint has two specific codes with this status, `cmek_feature_unsupported` and `cmek_key_disabled`. Because both arrive as HTTP 400, the status alone does not tell them apart.

**Symptom: some other error status appears.**

The general HTTP errors of the Claude API can occur on this method as well, in addition to the three codes above.

**Check for any failing request: the credential.**

Confirm both the kind of key and its scope. What the endpoint accepts is an Admin API key at the organization level with the scope `read:claude_code_managed_settings`.